**Q: We left `updateViaUpdatesHost` off, so Claude Desktop shouldn't contact `releases.claude.com`. Our network logs show update checks going there anyway. Why?**

Look at your bootstrap settings. Claude Desktop v3.6556.1 (2026-10-22) made update checks use `releases.claude.com` whatever `updateViaUpdatesHost` says, when two conditions hold: `bootstrapUrl`, the address for bootstrap remote configuration, is on `config.claude.com`, and `bootstrapEnabled` is not off. If your deployment meets both, leaving the key off does not keep update checks away from that host.

Your expectation matches older versions. Releases before v3.6556.1 use `releases.claude.com` for update checks only with `updateViaUpdatesHost` on, so a fleet with mixed versions can show both behaviors under the same configuration.